Over 50 million users, by the count on Anthropic's Problem Solvers page, are taking ideas and building them in natural language on a single platform that requires no coding experience. That platform is Replit, which is represented on the page by Michele Catasta, its President & Head of AI, and which builds on Claude.